**Q: After stopping a subagent mid-task in Claude Managed Agents, how do I get the main agent moving again? It's just sitting there.**

Send it something, such as a `user.message` event. In Claude Managed Agents (beta), a child thread normally sends the primary thread's agent a report when a turn ends. A child stopped by `user.interrupt` doesn't send that report.

While the primary thread's agent waits on the interrupted child, it doesn't start another turn until something else reaches it. A `user.message` from your client does that, and so does a report from another thread. If other subagents are still working, one of their reports can get the agent going. If the interrupted child was the only one working, follow the interrupt with a `user.message`.